**My company is claiming my personal Claude account for its Enterprise plan. Do I lose my chats and projects?**

Usually you can bring them along. During the 30-day window of a Claude Enterprise domain claim, sign in and pick one of two options:

- **Merge and join** brings your existing chats, projects, files, and memory into a new account in the Enterprise workspace.
- **Join fresh** starts you with a clean Enterprise account.

One exception applies. If the organization has HIPAA readiness or customer-managed encryption keys (CMEK) turned on, migrating data into it isn't supported. The company can still claim the domain and you are notified as usual, but you can only join fresh, and nothing from your personal account moves over.